Marisol runs a two-person software shop and has finished a Windows tutoring app that embeds Zoom meetings. She wants to know what has to happen before she hands the installer to her first school.

The deployment guide for the Windows Meeting SDK, part of the partner-built Zoom plugin in Anthropic's knowledge-work-plugins repository, names four requirements for releasing or publishing such an app. First, include the SDK files from the `\bin` folder. Second, include the required Microsoft VC++ (Visual C++) runtime libraries. Third, do not re-sign the protected SDK files, since a new signature on them causes Error 105035. Fourth, run the cleanup command for upgrades, `cptinstall.exe -uninstall`, with administrator privileges before a new version is installed over an older one.

Marisol can treat these four items as the outline of her release process for the Zoom Meeting SDK app.